Business notes can be converted into clear context records that are fit for reuse, holding facts along with evidence, scope, an owner and effective dates. The Claude marketplace listing for the Business Context Skills - Automations.app plugin gives this conversion to one of its 12 skills, which is called business-context-intake.